User requests for an app and the app's pre-approval setting are handled by four operations in the Zoom Marketplace API. Reading an app's user requests is a GET, updating the app's request status is a PATCH, and adding app allow requests for users is a POST, all sent to `/marketplace/apps/{appId}/requests`. Changing the pre-approval setting uses a separate path, `POST /marketplace/apps/{appId}/preApprove`. The Zoom plugin for Claude lists these in its reference file `marketplace-apps.md`.